An engineer is starting a .NET console tool that summarizes a museum's catalog entries with Claude, all submitted as one job, and he is filling in the top of the file. The job uses the Message Batches API, which accepts many message requests together. With the Anthropic C# SDK, batch code imports three Anthropic namespaces: `Anthropic`, `Anthropic.Models.Messages` and `Anthropic.Models.Messages.Batches`. The client is then created with `AnthropicClient client = new();`. A complete program that also waits and filters content blocks brings in the standard `System`, `System.Linq` and `System.Threading.Tasks` namespaces as well.

```csharp
using System;
using System.Linq;
using System.Threading.Tasks;
using Anthropic;
using Anthropic.Models.Messages;
using Anthropic.Models.Messages.Batches;

AnthropicClient client = new();
```

From here, `client.Messages.Batches.Create` submits the catalog entries.